**Fixing mistakes before Claude Code executes**

Cleaning up after a Claude Code run that went wrong takes much longer than correcting the approach beforehand. The place to catch a gap is in the written proposal, before execution begins, because a request to add or fix something there is quick. That proposal is the plan Claude hands over in plan mode. Go through it carefully instead of glancing at it, and have Claude fill in whatever is absent or off, at the spot you choose.